The `aud` claim in a Claude Tag identity token, the JWT Claude presents through Federated agent access, names the destination the token is meant for. It is a JSON array holding exactly one element:

```json
"aud": ["https://gateway.example.com"]
```

Because the audience says nothing about which organization sent the token, a verifier must check the subject (`sub`) as well. Configure the JWT library's audience option for this check instead of comparing the claim's raw text, since some libraries print a single-element array as a bare string.